`repository` and `digest` are the two fields to set for each image that you built for a forward proxy in a Claude Enterprise MCP tunnel's Helm install. They belong under `gateway.image` for `tunnel-gateway` and `tunnel.client.image` for `tunnel-client`, inside the existing top-level keys. Create a pull Secret before deploying, list it under `imagePullSecrets`, and confirm your digests in the rendered chart.

```yaml
gateway:
  image:
    repository: <repository>
    digest: <digest>
tunnel:
  client:
    image:
      repository: <repository>
      digest: <digest>
```